**Where Claude Cowork finds deal files and saves the sheet**

A finished call prep sheet lands in the same place as the files it was built from. To arrange this in Claude Cowork, a rep gathers documents like `mutual-action-plan.xlsx`, `call-notes-apr10.docx` and `proposal-v2.pdf` into one local folder and selects that folder in the chat bar. Claude then reads from that location and saves its output there. This location is called the working folder.